The ChEMBL connector, which gives Claude access to EMBL-EBI's ChEMBL database of bioactive compounds, is added for a Team or Enterprise organization by an organization owner. The owner follows four steps:

1. Navigate to Admin settings > Connectors.
2. Click "Browse connectors".
3. Click "ChEMBL".
4. Click "Add to your team".

These steps apply to organization owners, and individual users have a separate procedure under Settings > Connectors.